**Q: My tools share state, and I'd like to handle them one at a time. Is there a switch in the Claude API that stops Claude from asking for several in one go?**

There is. Claude may request multiple tool calls in a single response by default. To cap that, add `"disable_parallel_tool_use": true` inside the `tool_choice` value:

```json
{"type": "auto", "disable_parallel_tool_use": true}
```

Claude then uses at most one tool per response. "At most one" includes zero here, because `auto` lets Claude decide whether to call a tool at all.

The flag can be added to any `tool_choice` value. It does not get around model limits: Claude Opus 5.6, for example, still returns a 400 for the forcing types `any` and `tool`.